The `credentials` directory in an agent's sandbox holds a Linked billing customer's current OAuth access token and has mode `0700`. Linked billing is part of the Claude Platform OAuth beta. Your back end sends each new token into the sandbox over a channel that you build yourself. Code on the sandbox side, running as the agent's user, receives the token and writes it into the directory. In Python the directory is created like this:

```python
credentials_dir = config_dir / "credentials"
credentials_dir.mkdir(mode=0o700, parents=True, exist_ok=True)
```